Two interruptions in Claude Code were eased in version 2.1.269. Working-folder approval no longer halts artifact database reads whose results are saved into the session scratchpad. Separately, if a skill is called by a bare name and exactly one plugin skill matches it, the plugin skill's full name now appears in the message the Skill tool returns, the "Unknown skill" error.